Send the question, then start listening: that is the order a developer chose for the homework-planner app she is writing in Java. In testing, her activity log has gaps at the start of a run, and adding retries around the send changed nothing.

Claude Managed Agents sessions call for the reverse order, known as the stream-first pattern. A session's SSE (server-sent events) stream delivers only events that occur after it opens, so whatever happened between her send and her connection never appears on it. Opening the stream first closes the gap:

```java
try (var stream = client.beta().sessions().events().streamStreaming(session.id())) {
    client.beta().sessions().events().send(session.id(), EventSendParams.builder()
        .addEvent(BetaManagedAgentsUserMessageEventParams.builder()
            .addTextContent("Plan this week's assignments")
            .build())
        .build());

    for (var event : stream) {
        if (event.isAgentToolUse()) {
            System.out.println("[Using tool: " + event.asAgentToolUse().name() + "]");
        }
    }
}
```

Looping over `stream` directly, as shown, requires Java SDK 3.3.0 or later.